**Sixteen serum chemistry tests in a sample trial schedule**

Sixteen items make up one sample serum chemistry panel: sodium, potassium, chloride, bicarbonate, calcium, phosphorus, glucose, BUN, creatinine, albumin, total protein, total bilirubin, alkaline phosphatase, LDH, AST and ALT. A companion note states that pregnancy testing is done on serum and applies to women of childbearing potential. Both definitions are footnotes to the example Schedule of Activities (Section 1.3), which writers should modify as appropriate, in the NIH/FDA clinical trial protocol template. Anthropic's anthropics/healthcare repository holds that template in its clinical-trial-protocol skill.